**The cost reporting in Claude Code doesn't behave the way I remember. How do I tell what version I'm on, and who do I ask about my bill?**

A difference like that can come from an update. Claude Code is updated regularly, and updates may change how features work, cost reporting included. Check your current version with:

```bash
claude --version
```

Billing questions about your account go to Anthropic support. The Claude Help Center article "How to get support" at https://support.claude.com/en/articles/9015913-how-to-get-support gives the steps and explains who can reach a human agent on each plan.